**Pull request review: four new cases for a support-assistant eval**

The change adds cases to an eval of a support assistant built on the Claude API. Each comment names a task-design problem.

**Case 1: "Write a good summary of this ticket."**
Changes requested. The test for success criteria is whether two domain experts, working independently and shown one output, would reach the same pass or fail. "Good" leaves room for reasonable disagreement, so the score would track the grader's opinion as much as the model's capability.

**Case 2: exporting a list of open tickets.**
The grader looks for a particular filename that the prompt never mentions. A case that leaves a required output, filename or format unstated is under-specified. Please state the filename. Avoid overcorrecting into a numbered recipe of every step, because an over-specified prompt leaves the model nothing to decide.

**Case 3: routing a billing complaint.**
One of the few-shot examples is a light rewording of this case's expected answer, and it appears to have been pasted from the golden set, the collection of reference answers. That is label leakage, and copy-pasted few-shot examples are a frequent cause. The same check applies to the prompt, the system message, tool descriptions and files the agent can open: neither the answer nor a near-paraphrase should be visible in any of them.

**Case 4: marked as hard.**
The underlying question is simple, but it is wrapped in roundabout phrasing. A score on this case would show skill at deciphering the prompt. State the problem plainly, and if a hard case is wanted, pick a problem that is hard in itself.